The `zoom-video-sdk-ios` skill, part of the partner-built Zoom plugin in Anthropic's `knowledge-work-plugins` repository, opens with a numbered "Start Here" list of nine files to read in order. It begins with `ios.md`, moves through concepts, an example, scenarios and references, and ends with troubleshooting:

```
1. ios.md
2. concepts/lifecycle-workflow.md
3. concepts/architecture.md
4. examples/session-join-pattern.md
5. scenarios/high-level-scenarios.md
6. references/ios-reference-map.md
7. references/environment-variables.md
8. references/versioning-and-compatibility.md
9. troubleshooting/common-issues.md
```